A token like `cGFnZV90b2tlbl9leGFtcGxlXzE3MzQ1Njc4OTA=` can appear in the `next_page` field when the Claude API lists a group's members through `GET /v1/compliance/groups/{group_id}/members`. Code should hand it back unchanged and avoid decoding it or reading meaning into it, since its format may change with no notice. Returning the token fetches the following set of members. On the List Compliance Group Members endpoint, the place to send it is the optional query parameter `page`.